All 700 employees, on three kinds of device (laptops, phones and tablets), were given Claude for Enterprise at the organization that manages Norway's sovereign wealth fund. The full-workforce rollout belonged to a multi-layered AI strategy built around organizational change management and technical integration. According to Anthropic's financial services guide to building autonomous AI agents, the organization behind that strategy was Norwegian Bank Investment Management (NBIM).